"What goes after `Bearer`?" asks Lucas, an analyst at a retail chain who copied a download command from a friend. The friend's command used an Anthropic API key, while Lucas's team reaches Claude through Google Cloud.

His goal is Retrieve Message Batch results, the endpoint that streams a Message Batch's per-request results as a `.jsonl` file. On Google Cloud (Anthropic managed), the example request still uses an `Authorization: Bearer` header, but the token is produced by the command `gcloud auth application-default print-access-token`. Wrapping that command in `$(...)` lets the shell insert its output into the header:

```bash
curl https://claude.googleapis.com/v1/projects/$ANTHROPIC_GOOGLE_CLOUD_PROJECT/locations/global/workspaces/$ANTHROPIC_GOOGLE_CLOUD_WORKSPACE_ID/invoke/v1/messages/batches/$MESSAGE_BATCH_ID/results \
    -H 'anthropic-version: 2026-10-21' \
    -H "Authorization: Bearer $(gcloud auth application-default print-access-token)"
```

Lucas also replaces his friend's `api.anthropic.com` address with this `claude.googleapis.com` URL, which carries his project and workspace.